A junior developer at a logistics firm copied `C0456EFGH` out of Slack and is about to paste it into a URL to change a channel's Claude Tag settings. Her colleague notices that it doesn't look like the identifiers in their other calls.

He is right. In the Claude API's beta Update Slack Channel endpoint, the `id` path parameter is a string holding the channel's identifier, and that identifier starts with `slch_`:

```
POST /v1/organizations/claude_tag/slack_channels/{id}
```

Values such as `C0456EFGH` are a different thing. In the `BetaClaudeTagSlackChannel` object that the endpoint returns, the Slack channel ID appears under `slack.channel_id`, next to `slack.workspace_id`, while `id` is a separate top-level field. A quick check that the value begins with `slch_` catches the mix-up before the request is sent.